**Repeated error results when navigating a file's code**

Claude may try to jump to a definition or find references in a file and get an error result on every attempt. Claude Code responds this way when it is unable to start the language server for that file. The error applies per call, so each request on the file fails. These navigation requests are calls to the LSP tool, which needs a running language server.